**Exercising the commerce-agents merchant tools over an in-memory session**

To check the table of merchant tools that the hosted agent in anthropics/commerce-agents calls, from reads such as `get_listing` to the live write `apply_change`, the repository provides tests that open an MCP session held in memory. Running pytest on the directory below carries them out. It is the `tests` folder of merchant-mcp-server.

```bash
pytest merchant-agent/managed-agents/merchant-mcp-server/tests
```